Within months, support staff at Gumroad went from mainly answering creators' questions after they got in touch to resolving queries faster, shipping features, and fixing bugs. One of them likened the change to a promotion, saying Claude had "effectively promoted" the customer supporters. The remark comes from Vatsal Kaushik, quoted in Anthropic's case study on the e-commerce platform for digital creators.